Picking up a half-finished operations bot for a bakery franchise, a contractor has to add a way to store the store-opening checklist PDF for Claude. She remembers that this capability once needed a special opt-in header, and the project pins an `anthropic` Python package older than 0.124.0.

The capability is the Claude Files API, and it is now out of beta. Current code calls it through `client.files` on an ordinary client and sends no beta header, so the older `files-api-2025-04-14` header is not needed. The version pin does have to move, because this form requires SDK 0.124.0 or later.

```python
import anthropic
from pathlib import Path

client = anthropic.Anthropic()
uploaded = client.files.upload(file=Path("opening-checklist.pdf"))
print(f"File ID: {uploaded.id}")
```

The printed ID goes into Messages API content blocks as `file_id`. This works only where the Files API is offered, which excludes Amazon Bedrock and Google Vertex AI.